# Questions about your Claude account and Claude Tag in Slack

Claude Tag is Claude working in Slack. Several problems with it trace back to how a person's claude.ai account relates to their Slack identity.

**How does claude.ai know which Slack user I am?**
It uses a connected Slack account. If there is none, it uses the email address on your Claude account.

**My Slack email and my Claude email are different. Does that matter?**
It matters when you open a claude.ai session link that Claude posted in Slack and get a not-found page. Connect your Slack account first by sending `@Claude` a direct message, which prompts you. Also sign in to claude.ai with the account that belongs to the Claude organization paired with your Slack workspace.

**Where in Slack do I set up a connector?**
Slack has no connector settings of its own. You set connectors up and authenticate them on claude.ai.

**Claude can't see my connector in our DM. What do I check?**
Begin with the account: DM `@Claude`, and it prompts you to connect your Claude account if that hasn't been done. Next, open claude.ai/customize/connectors/yours and confirm that the connector is listed and isn't asking to be connected. After connecting or reconnecting it, send a new top-level direct message, since existing DM threads keep their original connectors.

**Why can't I connect our custom connector?**
On a Team or Enterprise plan, an Owner has to add a custom connector to the organization before you can connect it.